The create-session request in Claude Managed Agents (beta) starts a session without testing the agent's Model Context Protocol (MCP) servers. Neither connectivity nor credentials are validated at that point. The request does compare each declared server's host with the environment's networking, and it fails if the organization has turned off the MCP connector. A server that is unreachable, or that refuses the credential supplied from a vault (a registered collection of credentials), does not stop the session from starting. The session accepts interaction, and the failure is reported through a `session.error` event.